An events caterer runs a Java menu-quote generator on a Claude API key that is not scoped to one workspace. The developer has the id of the workspace to use and is searching the request builder for a field to hold it.

The place for it is the client. For a key not tied to a single workspace, the Anthropic Java SDK setup sends the workspace id, a value of the form `wrkspc_...`, in a header named `anthropic-workspace-id`. The header is added with `.putHeader(...)` in the `AnthropicOkHttpClient.builder()` chain.

```java
import com.anthropic.client.AnthropicClient;
import com.anthropic.client.okhttp.AnthropicOkHttpClient;

AnthropicClient client = AnthropicOkHttpClient.builder()
    .fromEnv()
    .putHeader("anthropic-workspace-id", "wrkspc_...")
    .build();
```

`.fromEnv()` inside the chain still takes the credentials from the environment, so the key is not hardcoded. The caterer's real workspace id replaces `wrkspc_...`.